**No PDFs, no images, just editing a text file that's nowhere near 1 MB. Still got CLIJSONDecodeError in Python. Bug?**

This is expected behavior in the Python Agent SDK. The error fires when one message from Claude Code is longer than `max_buffer_size`, whose default is 1,048,576 characters, and plain text can get there too. Messages produced by the Edit and Write tools can reach that limit on a file well under 1 MB. Whether they do depends on how much of the file changes, so a file being smaller than the limit doesn't guarantee that its messages fit.

Set a larger `max_buffer_size` in `ClaudeAgentOptions` if your agent edits or writes sizable text files.